**Q: Which beta header unlocks the 1M context window on Claude Opus 5.6?**

None is required. The context window on Claude Opus 5.6 is 1M tokens without a beta header. For a developer migrating from Claude Opus 4.5 or Claude Opus 4.1, that is an increase from 200k tokens. An ordinary Messages API request body is enough:

```json
{
  "model": "claude-opus-5-6",
  "max_tokens": 4096,
  "messages": [{ "role": "user", "content": "..." }]
}
```

When you size your inputs, remember that the same text can take up to about 35 percent more tokens on Claude Opus 5.6 than on Claude Opus 4.5 or 4.1.